**Q: Where can I see whether spans are actually reaching my Anthropic telemetry destination?**

Look at `delivery_health.traces` on each item of the `anthropic_beta_telemetry_destinations` data source in the Anthropic Terraform provider. It holds the most recent results of span deliveries to that destination, in three read-only strings:

- `last_error`: a message describing the most recent failed delivery.
- `last_error_at`: the time of that failure.
- `last_success_at`: the time of the most recent successful delivery.

Both error attributes stay null until a delivery first fails. `last_success_at` is null until a delivery has succeeded.